Token usage shows up in OpenTelemetry traces on Claude Platform whichever tracing option is set up. The same goes for requests to the Messages API, the Message Batches API, and the Sessions API. A developer who needs only those four kinds of data gets them from SDK tracing in the Anthropic SDK, from API tracing in the Claude API, or from both running together.